**Example questions for the `wolfram_alpha` tool**

The `wolfram_alpha` tool in the Claude Cookbook recipe "Using the Wolfram Alpha LLM API as a tool with Claude" (April 3, 2024) lets Claude send queries to Wolfram Alpha and answer from the computed results. The Python `anthropic` SDK code, with `claude-haiku-5-5` as the model, exercises it on three types of question. General knowledge is represented by the 5 largest countries by population, mathematics by the square root of 1764, and scientific data by the distance between Earth and Mars.